Elspeth, a secondary school teacher in Glasgow, wants Claude to use British spelling whatever she asks about, from lesson plans to recipes. She packaged that rule as a folder of instructions with a description about lesson plans, then noticed that it made no difference in chats on other subjects.

The folder she built is a custom skill, and a skill loads only when a task matches its description. That makes it the wrong home for a rule meant to hold all the time.

Instructions for every conversation belong in Claude's personal preferences or in project instructions rather than in a skill. Elspeth should move the spelling rule there. A skill remains the right choice for something tied to one recurring kind of task, such as the format her department uses for lesson plans, which Claude needs only when she asks for one.